**Can Claude tell me why a desk is unavailable in Robin, or only that it is?**

It gives the reason. Through the Robin (Workplace) integration, Claude can check whether specific desks can be booked, and when one can't, it reports the policy reason behind the refusal. For a broader search, Claude can find a free desk on any floor for a given day or time window, and you can narrow the results by amenities if you like. The amenity filter is optional, so a plain request for any open desk on a date works too.